**What is `crc:master` in Zoom, and what can an app call with it?**

`crc:master` is one of Zoom's classic OAuth scopes, the named permissions that are each associated with a set of APIs. CRC stands for Conference Room Connector, and the scope's description is "View and manage sub account's CRC configuration". Although the description mentions managing, the Zoom plugin's `classic-scopes.md` reference (in the anthropics/knowledge-work-plugins repository) lists just one associated API: Get participant identifier code. The neighbouring scope `crc:read:admin`, described as "View and manage CRC configuration", lists that same single API, while `crc:master` is the one worded for a sub account's configuration.